**Got `external_storage.failed`. Where's the failure reason?**

The event doesn't carry one, and it doesn't list the workspaces that use the bucket either. In Claude API organization webhooks (beta), both customer-owned storage events, `external_storage.failed` and `external_storage.recovered`, put three fields in `data`: the event `type`, the bucket's `id` (prefix `estrg_`), and `organization_id`.

```json
{
  "type": "event",
  "id": "whe_2b7e9d4c1a6f8035e2d9b6c3a0f51e84",
  "created_at": "2026-12-02T06:41:19.305127Z",
  "data": {
    "type": "external_storage.failed",
    "id": "estrg_01SDCCSbTxrXDpWc1phhtcfK",
    "organization_id": "org_011CZkZBj9RsYd3wNcHvKq6t"
  }
}
```

After returning `2xx`, pass `data.id` to `GET /v1/organizations/external_storage/{external_storage_id}` with the `anthropic-beta: efs-2026-10-01` header and an Admin API key or `org:admin` token to see the bucket's status.